**Q: We don't have BigQuery or Snowflake connected in our triage channel, so I figure Claude Tag can't make charts for us. Correct?**

That's not the case. Claude Tag can build charts with no connection, because the Slack channel's history is itself data. In a triage channel it can chart request volume, or how long requests waited before getting a first reply.

You ask with a Slack message mentioning `@Claude`. Claude reads the channel history, posts progress in the thread, and delivers a chart with a short answer there.

A data warehouse connection is required only when the numbers live in a warehouse, the database holding analytics tables, because that connection runs the queries. An admin can add one if the channel later needs it.